**Q: With Claude Approvals, I opened a pull request and it met the one-person requirement without anyone else looking at it. How do I force a second pair of eyes?**

That happened because the author can count as one of the required approvers. In the Claude Approvals policy file, `.claude/approvals.yml`, the `seats` key of a rule's verdict says how many people have to approve and which set of accounts they come from. You keep an account out of that set by listing it with `"!"`. To leave out the pull request's authors, add the `"!pr/authors"` item:

```yaml
seats: [{ count: 1, from: [humans, "!pr/authors"] }]
```

This requirement asks for one person from `humans` who isn't one of the known authors. Approvals reads policy files from the default branch, so the change applies after it's merged there.